**`_browser_state` (TypeScript: `browserState`)**

`_browser_state` in Python, or `browserState` in TypeScript, is how a custom driver reports state in the beta browser toolset of Anthropic's SDKs. The SDK invokes it after every call that returns a result, and refused and failed calls count. The report lists all open tabs. Its `state_changes` holds what happened since the previous report: tabs that opened, download events, navigations blocked by the driver's request hook, and native dialogs that the driver dismissed.